**Headers of List Message Batches**

The Claude API's List Message Batches endpoint (`GET /v1/messages/batches`, beta reference) accepts three headers that are each marked optional. `anthropic-version` takes a string, such as `2026-10-21`. `anthropic-beta` takes an array of `AnthropicBeta` values. `anthropic-workspace-id` takes a string, and the example request for Claude Platform on AWS fills it with a workspace ID.